The Chat SDK × Claude Managed Agents quickstart, found at `managed-agents/chat-sdk` in the anthropics/claude-quickstarts GitHub repository, is a research analyst that works in a browser chat window. Two pieces share the job. Vercel's Chat SDK owns the chat surface, and Claude Managed Agents (agents that Anthropic runs, with server-side sessions) owns the research through one persistent session per conversation. The analyst's reply streams token by token while a live feed shows the tool calls it makes. After a turn, its tool calls stay in the transcript as a collapsible trace.